**What happens if I make a mistake in a `PreToolUse` hook in the Enterprise Admin Console?**

*Does Claude Code skip the broken one and keep the rest?*

No, it drops all of them. If a `PreToolUse` hook (one that runs before Claude uses a tool) contains a value that Claude Code can't read, none of your organization's hooks load. The developer sees a settings error every time Claude Code starts, and nothing stops them from continuing to work without your hooks.

That makes a small rollout worthwhile. If your organization has a parent organization, put the hooks in one group's policy first and confirm they load there before you add them for everyone.